Priya runs the engineering side of a small firm that ships Model Context Protocol (MCP) servers, and she is writing a risk memo. She wants to know which parts of the rules for retiring protocol features are still unsettled.

The place to look is SEP-2596, "Specification Feature Lifecycle and Deprecation Policy," a Process proposal created 2026-04-17 that reached Final status. It left four questions open:

1. How long Tier 1 SDKs must support a given specification revision.
2. Where telemetry for the "negligible adoption" deprecation criterion should come from.
3. Whether features should have maturity tiers.
4. Whether the protocol should carry a wire-level deprecation signal.

Priya should list these four as undecided by SEP-2596. The SEP is a historical record of the design as accepted, so any later resolution would show up in the current specification and its changelog.